**Onboarding a new contributor with a Claude Code skill**

Getting a new contributor's development environment running is the purpose of one example in the claude-code-setup plugin's skills reference. Claude is told to begin with a bundled prerequisite check, `bash scripts/check-prerequisites.sh`. It then installs dependencies with `npm install`, copies the environment template with `cp .env.example .env`, prepares the database with `npm run db:setup`, and verifies everything with `npm test`, reporting any issues encountered at the end. Because the frontmatter holds `disable-model-invocation: true`, the skill runs only when a user asks for it. Its name in anthropics/claude-plugins-official is `setup-dev`.